A results file from last night's security scan is waiting for Mei, a junior developer. It lists many findings, and she cannot tell which lines of her code they refer to.

The NightVision plugin in the Claude plugin marketplace has a skill for this, called Scan Triage. It interprets scan results produced by two engines, ZAP and Nuclei, and it accepts those results in either SARIF or CSV format. To connect a finding to the code responsible, Scan Triage pinpoints the vulnerable code using Code Traceback annotations.

Mei first installs the NightVision CLI and authenticates with her API token. She can then run `/scan-triage` to invoke the skill directly, or use a plain prompt: "Triage the results from my latest NightVision scan".